"The session was created, so the connections must be fine," reasons a developer whose catering-order agent reads a booking system through an MCP server and calls a supplier's host from its sandbox. In Claude Managed Agents, that conclusion covers only one failure.

`sessions.create()` returns a 400 when `limited` networking blocks one of the agent's MCP server hosts. A wrong credential is not caught there, and neither is a blocked host that the agent reaches only from the sandbox at run time. Both appear on first use.

For jobs that depend on MCP servers, credentials or locked-down hosts, one cheap probe turn goes before the real kickoff:

```
Confirm you can reach the booking system and list 1-2 items; don't start the task
```

He verifies the reply, then sends the task. Agents with no external dependencies can skip the probe.